**Bring-up checklist for a new self-hosted Managed Agents worker host**

Before sending real traffic to a new host in Claude Managed Agents (beta), run one test session with a memory store attached and confirm each item.

**The worker is counted.** From your operations tooling, not the worker host, read the queue with your organization API key (Python SDK):

```python
import os

import anthropic

client = anthropic.Anthropic()

stats = client.beta.environments.work.stats(os.environ["ANTHROPIC_ENVIRONMENT_ID"])
print(stats.workers_polling, stats.depth)
```

`workers_polling` counts workers that polled in the last 30 seconds. If it never leaves 0 and the worker uses an environment key, verify that the host has both `ANTHROPIC_ENVIRONMENT_KEY` and `ANTHROPIC_ENVIRONMENT_ID`. A worker that you wrote must also send `Anthropic-Worker-ID` on each poll, since workers without that header are not counted.

**The test session gets claimed.** Don't wait for an error, because a queued session waits and does not fail. If it stays queued, nothing is claiming work; `depth` shows how many items are waiting.

**The mount path is writable.** Log text reading `cannot create the memory store's folder` with `the worker host must make this mount path writable` means that the worker's user can't make directories under `/mnt/memory`. Create `/mnt/memory` and `chown` it to that user. macOS hosts follow separate preparation steps.

**The per-session secret arrives.** A failed work item with `the work item carried no sessions token` in the log (`ErrSessionMemoryNoToken` in Go) means that the work item's `secret` never reached the worker. Your code may not have forwarded it, so forward it. Alternatively, memory stores on self-hosted sandboxes may not be enabled for your organization. If one process both polls and runs sessions and still logs this, contact support.